**Rebuilding history from a domain model**

Rebuilding from a domain model means converting Claude API messages into ORM objects, dataclasses or a "normalized" form, then regenerating `messages` from them. The round trip is where interior whitespace, number formatting, key coercion and string-versus-block shapes drift. On preserved-thinking models such as Claude Fable 5.2, each `thinking` block is checked against the conversation that produced it, and the check tolerates only a limited set of differences. Drift outside that set breaks it. Store and replay the messages as they went over the wire.